A sourcing manager wants to see at a glance who picked the supplier and whether the choice matched the recommendation.

Claude for Manufacturing's skills are told not to paste a raw record (a handoff to another skill or a store). They save the full record where its contract says, or to a file next to the run's other outputs, and name that file in the reply. They then show a short table of the fields a person decides on, under their contract names so nothing is lost in translation: the key, the status, and whichever of these the record has:

`fields_missing`, `data_complete`, `decided_by`, `decided_at`, `follows_recommendation`, `actuals_confidence`, `geometry_path`, `reading_basis`, `approval`

The table has one row per record, or one row per field for a single record, and never more than about a dozen rows.